A researcher supervises several Claude Code sessions from `claude agents`. One session is in the middle of a turn, and he wants to know what happens if he replies to it or sends it a slash command right now.

Claude Code 2.1.287 changed how both cases work. Replies from `claude agents` arrive as queued messages. Slash commands sent while a turn is running now run when that turn ends, with one exception in that release: `/stop` is not held until the end of the turn.

A later release adjusted this for three commands. It changed `/model`, `/effort` and `/rename` sent from `claude agents` to a busy background session to apply right away, without a confirmation, instead of when the turn ends.